**`resumption-2026-10-08` and the opening request**

`resumption-2026-10-08` is the `anthropic-beta` header value that the first request of a Resumable Messages turn sends to the Claude API. The same request holds a user message and a `resumption` field of type `enabled`, with no token yet. In the Anthropic Python SDK, `betas` supplies the header for this beta feature:

```python
import anthropic

client = anthropic.Anthropic()

with client.beta.messages.stream(
    model="claude-opus-5-6",
    max_tokens=32768,
    messages=[{"role": "user", "content": "Write a 20,000-word guide to SQL indexes."}],
    resumption={"type": "enabled"},
    betas=["resumption-2026-10-08"],
) as stream:
    response = stream.get_final_message()
```